**Q: How do I tell whether my Claude API app needs prompt caching or message threads? Both sound like "stop repeating yourself."**

Look at what is being repeated. Prompt caching addresses reading: a long prompt that gets read again on every call. Message threads address uploading: a long conversation that keeps growing and is sent up again with each call. Threads are added on top of caching, so a long-running chat may use the two together.

Three situations are reasons to skip threads or watch them closely. One is a task that finishes in a single call. Another is code that rewrites the conversation history. The third is a workload that needs context editing or compaction. Check your request-building code for those before adopting threads.